The marketing budget at a bicycle maker was billed for a long stretch of warranty-claim drafting. The developer who maintains the internal billing job checks the math, finds it correct, and wonders why Claude filed support work under marketing.

Claude didn't file it. In Usage and Cost Analytics API reports by claude.ai project and project tag (beta, for Claude Enterprise organizations with access to project tags), attribution is self-reported. People choose the project in which they do their work, and people choose the tags on that project. A project tag is a key and value label, for example `cost_code` set to `CC-4410`. Claude doesn't check that the work belongs to the project or to the tag, so warranty drafts written inside a marketing project count toward that project. The billing job should treat each row as what staff declared, and the company should plan for that before charging departments.